Lowering effort can drop an agent below its quality bar, and combining two loop changes does not always help accuracy. One model in the November 2, 2026 Claude latency optimization cookbook never reached 95% at low effort, topping out at 94.9% and bottoming at 93.8%, while high effort kept it between 97.5% and 98.1% in every loop variant. In the middle, medium effort qualified with just one change enabled: 97.1% using prefetch or 95.9% using bigger pages. That model was Sonnet 5.5 on the Claude API.